Triaging thousands of incoming non-disclosure agreements (NDAs) is the kind of job a custom Contract Review agent might take on, in an example from Anthropic's legal industry guide. A platform or legal engineering team builds the agent on the Claude Platform and leaves the runtime to Anthropic, which takes care of long-running sessions, scoped permissions and the audit trail. This hosted service is called Claude Managed Agents, and it accepts any agent built on the Claude Platform.